A cleanup that saves nothing should end in a written conclusion, not in another batch of edits to the same prompt. To make that happen in a cost-reduction search for a Claude app, the threshold is set before the round: a specific cost the cleaned prompt has to beat. If the measured cost does not come in under it, the prompt lever is declared exhausted for that app and the finding is recorded. This advance commitment is the pre-registered falsifier.